It is week two of an AI trial at a call center, and the manager's boss is already asking why the numbers haven't moved. She needs a realistic calendar to show him. Anthropic's Enterprise AI Transformation Guide says most successful pilots run 8-12 weeks, which it describes as "long enough to see meaningful patterns, short enough to maintain momentum." It lays out what to expect along the way. The first 2-3 weeks go to onboarding and adjustment as users learn the tool. Measurable efficiency gains typically emerge by week 4-6. Quality improvements and adoption patterns become clear by week 8-10. By that schedule, her agents are still in the learning period, and week 4-6 is when she and her boss would typically begin to see efficiency gains in the data.